The `ip_ranges` field of an IP allowlist write in the Claude Admin API (beta) states the complete list that the organization should end up with. It is not a set of additions. If the stored list holds `198.51.100.0/24` and `203.0.113.0/24` and the goal is to add `2001:db8::/48`, the field in `POST /v1/organizations/ip_allowlist` carries all three:

```json
["198.51.100.0/24", "203.0.113.0/24", "2001:db8::/48"]
```

A range that is missing from the field is removed. One request is therefore enough to block the organization's users and its other systems.